**What exactly does `display: "summarized"` return on Claude Opus 5.6?**

*Reasoning only, or the between-tool notes too? Using the Python SDK.*

Both. On Claude Opus 5.6, `"summarized"` returns summaries of the model's reasoning and summaries of its progress updates, mixed together. A progress update is text between tool calls that's longer than a sentence or two. Without a `display` setting, the `thinking` blocks are empty and you see neither kind.

Here is the setting in a Python SDK call:

```python
client = anthropic.Anthropic()

thinking = {
    "type": "adaptive",
    "display": "summarized",
}

response = client.messages.create(
    model="claude-opus-5-6",
    max_tokens=16000,
    thinking=thinking,
    messages=[{"role": "user", "content": "..."}],
)
```

If you want progress summaries alone, use the beta value `"updates"` with the `thinking-display-updates-2026-08-18` beta header.